A research assistant for a podcast team sometimes gets an empty result when it asks Claude to condense a long session. The developer retries the identical request each time and wants a smarter rule.

With on-demand compaction on the Claude API (beta header `compact-2026-09-04`), a request carrying `"compaction": {"type": "summarize"}` can return a 200 with empty `content`. The `stop_reason` says what to change before resending:

- `"max_tokens"`: the summary was cut off, so she raises `max_tokens`.
- `"model_context_window_exceeded"`: the summarization prompt had no room, so she shortens `instructions` (the optional custom summarization prompt) or sends fewer messages.
- `"tool_use"`: the model called a tool instead of summarizing, so she resends with `instructions` telling it not to call tools.

`max_tokens` caps the whole call, thinking included. Claude Opus 5.6 writes long summaries, so on that model it should be at least 16,000.